# Exercises: tool results in a Python loop for Claude's async tools

Each exercise uses this stand-in for a slow tool. An async tool loop on the Claude Messages API (with a model that supports async tools) runs it in a background thread and reports on it with `tool_result` blocks.

```python
import threading

stop = threading.Event()


def run_tests(package: str) -> str:
    if stop.wait(timeout=10):
        raise RuntimeError("The test run was stopped.")
    return f"{package}: 227 passed, 1 failed (test_login)"
```

**Exercise 1.** Claude calls the tool with the number 7 as `package`. What does the loop send?

*Answer.* The value isn't a string, so no work starts. The loop replies immediately with `"content": "Missing input: package"` and `"status": "failed"`. An absent `package` gets the same reply.

**Exercise 2.** The run for `api` completes and one test fails. Is the result marked as failed?

*Answer.* No. The function returned normally, so the call succeeded. The block holds the original `tool_use_id` and the summary as `content`, and Anthropic's example adds no `status` field.

**Exercise 3.** The program calls `stop.set()` three seconds into the run. What happens in the thread?

*Answer.* The shared event ends the 10-second wait early, and the function raises `RuntimeError("The test run was stopped.")`.

**Exercise 4.** How is an exception from background work reported?

*Answer.* It goes out later, as a block with `"status": "failed"`. The `content` includes the exception's type and message, built as `f"{package}: {type(error).__name__}: {error}"`.

**Exercise 5.** A real test runner replaces the fixed summary. What must change before its output is returned?

*Answer.* Real output is untrusted. Escape its angle brackets before placing it in the `tool_result`.